# Claude Code messages: quick questions and answers

**Claude Code printed `Could not compact`. What should I type?**
Look for a command in the message and run it. With no command named, first resolve whatever error is displayed, and run `/compact` after that.

**My long prompt was "saved to a file". Do I need to do anything?**
The full notice is `Your message was too long to send to Claude in full, so it was saved to a file for Claude to read.` Your job is a review: read Claude's reply and make sure that nothing your message asked for was left unanswered.

**The screen says `Waiting for API response · will retry in`. Is something broken?**
That line belongs to Claude Code's automatic retries. If it keeps showing, investigate it as a network problem.

**Can I resume sessions after my machine was offline?**
Not the ones counted in this message: `N sessions ended while this machine was offline — the environment was cleaned up on the server and can't be resumed.` The server has removed their environment, so those sessions are over. Claude Code lists the message among its network errors.

**Where do I find my privacy settings when Claude Code can't load them?**
After `Unable to fetch your privacy settings at this time`, open them on claude.ai at https://claude.ai/settings/data-privacy-controls.

**Do these answers depend on where I run Claude Code?**
Runtime errors and their recovery commands apply across the CLI, the Desktop app and cloud sessions, which all wrap the same Claude Code CLI.